**Q: Fetched pages bloat my Claude API input. Which lever?**

Use dynamic filtering in the web fetch tool. It keeps a page's boilerplate out of Claude's context, so you are not billed input tokens for material the task never uses. This follows the general rule for input cost on the Claude API, called progressive disclosure: send the model what the task needs and let it fetch the rest. Fewer input tokens do not automatically make a task cheaper, so validate the change against your eval and compare cost per completed task before and after you adopt it.